**Found a broken link in the Model Context Protocol Governance Working Group charter. Does fixing it need Core Maintainer sign-off?**

A broken link counts as an editorial fix, and editorial fixes to the MCP Governance Working Group charter may land autonomously. Typos and rewordings that do not change meaning fall in the same category. The line is intentionally narrow: anything that changes the meaning, scope or applicability of an existing rule is substantive. Amendments of that kind need Working Group consensus first and then Core Maintainer approval. Correcting a misspelled word is editorial, for example, while raising a success criterion from 3 recorded meetings to a higher number changes its meaning and takes the amendment route.